**I'm new to the Claude Security plugin for Claude Code. When it reviews a suggested fix, what is the reviewer actually trying to work out?**

The plugin's patch review brief gives the reviewer a single question: what can an attacker do with this change in place that they should not be able to? The brief names two ways that can happen. First, the change itself may open a path that an attacker can use. Second, the finding's own exploit, meaning the attack that the patch was meant to fix, may still be reachable by another route. A finding here is a vulnerability that the plugin's scan confirmed, and the change is the patch proposed for it. The brief, `patch-review-brief.md`, labels this "The one question."